**A Managed Agents session resumed before all blocking events were resolved**

A client of the Claude API's Managed Agents beta may see a session that was idle with the `requires_action` stop reason start running again while some ids from `event_ids` are still unanswered. It can happen after a partial resolution, after a `user.message` is accepted, or without the client sending anything. The ids in the next `session.status_idle` event may also differ from the earlier list. All of this is possible when the session has `async_tools` enabled; otherwise, resolving only some ids re-emits the idle event with the rest.